If a safety enforcement action is ever taken over traffic from one of your buyers, attribution lets it apply to that customer instead of your whole organization. On the Claude API this requires registering the buyer once and tagging each of its requests. The Python SDK does both with a user profile:

```python
profile = client.user_profiles.create(
    name="Example Corp",
    access_type="passthrough",
    external_user_details={"reference_id": "cust-123"},
)
message = client.messages.create(
    model="claude-opus-5-6",
    max_tokens=16000,
    messages=[{"role": "user", "content": "Hello"}],
    user_profile_id=profile.id,
)
```

For later requests, reuse the stored `uprof_` ID, because the create call is not idempotent. A customer that uses your product rather than buying API access gets no `access_type` argument, and the default `application` applies.